**Claude for Sheets: two benefits**

Claude for Sheets has two strengths according to a reference answer in the evaluation set of the Claude Cookbook guide "Retrieval augmented generation" (July 2, 2024). First, it lets users test prompts across evaluation suites in parallel, which is faster than running chained prompts sequentially. Second, it is well suited to office tasks such as survey analysis and data processing. The reference answer is the expected response that the guide uses for grading, and it dates from that July 2024 question set.